While an artifact is being scored against its rubric in Claude Managed Agents (beta), a client cannot read the grader's thoughts, because that reasoning is opaque. What the client can observe is a sign of activity: a heartbeat on the session event stream, tagged with the `outcome_id` of the outcome under evaluation. This heartbeat has the event type `span.outcome_evaluation_ongoing`.